`ANTHROPIC_LOG=info` and `ANTHROPIC_LOG=debug` are two settings for Claude SDK logging, which includes request and response detail and helps when debugging the beta tool runner. The `debug` level is the more verbose one. Three SDKs read the environment variable: Python, TypeScript and Java. It isn't read by the Go, Ruby, C# or PHP SDKs.

```bash
# Info level
export ANTHROPIC_LOG=info

# More verbose output
export ANTHROPIC_LOG=debug
```